Comply, replace, remove, seek legal review, seek commercial license: these five actions are the recommendations available in a license memo written for a lawyer or for an engineer who has access to an attorney. Before recommending any of them, the review sorts dependencies into license families, ties obligations to the way the software is deployed, and calls out license-unknown packages along with non-OSI ones posing as open source. Anthropic ships this review as `oss-review`, a skill of the `ip-legal` plugin in claude-for-legal.